# Lab exercise: repair five C# lines for `Anthropic` v13

Each item below was valid with v12 of the Claude C# SDK. In v13, which sends API version `2026-10-21`, `MessageParam` and `BetaMessageParam` are unions of three classes, one for each of the user, assistant and system roles. Work out the repair before reading the answer.

**1.** `Messages = [new() { Role = Role.User, Content = "Hello, Claude" }],`

Name the class and delete `Role`. The class converts to the union implicitly.

```csharp
Messages = [new UserMessageParam { Content = "Hello, Claude" }],
```

The shorter `new UserMessageParam("Hello, Claude")` is also valid.

**2.** `if (message.Role.Value() == Role.Assistant) { }`

The `Role` enums are gone from `Anthropic.Models.Messages` and `Anthropic.Models.Beta.Messages`. Compare with `MessageParamRole.Assistant`. A beta message's `Role` holds a `BetaMessageParamRole`.

**3.** A `with` expression that gives a `MessageParam` new `Content`.

The union lets you read `Role` and `Content` but not set them. Obtain the role's class through `TryPickUser`, `TryPickAssistant`, `TryPickSystem`, `Switch` or `Match`, and put the `with` expression on that object.

**4.** A field declared as `MessageParamContent`.

Rename it `MessageContentParam`. The beta type `BetaMessageParamContent` is now `BetaMessageContentParam`. System messages don't use these classes, because they have content classes of their own.

**5.** An initializer that sets `ClearAt` or `OutputConfig` on a `BetaMessageParam`.

Both properties exist on `BetaSystemMessageParam` only. Build that class when you need either one, and remove them from user and assistant messages.